**One call turns sub-agent extracts into an answer**

After Claude Haiku 5.5 sub-agents (helper models that read the PDFs) have returned their extracts, a single Claude API request produces the final answer. It has three arguments: the model ID of Claude Opus 5.5, a `max_tokens` value of 4096, and a `messages` list holding the question and the combined extracts. In Python, where `client` is an `Anthropic()` instance from the `anthropic` package, the request reads:

```python
response = client.messages.create(model="claude-opus-5-5", max_tokens=4096, messages=messages)
```

This line is the synthesis call in Step 6 of "Using Haiku as a sub-agent," the Claude Cookbook recipe published on March 13, 2024.